`session_id` and `request_id` behave differently across the two Inference hooks requests that surround a model call: the prompt frame, which carries the conversation, and the tool call frame, which lists Claude's tool calls. When `session_id` has a value, both frames show the same one. `request_id` is not shared, because the tool call frame receives an identifier of its own. That identifier is opaque, as the prompt frame's is. Inference hooks are offered only to Claude Enterprise organizations.